# Advice column: "I'm on leave, locked out, and my Claude Code tasks are still running"

*I scheduled several Claude Code cloud tasks, then left for a month abroad without VPN access. Claude Code now returns a 403 saying `Your IP address isn't in this organization's allowed range.` A teammate tells me the tasks are still going. How? — Away*

Dear Away,

Your Claude Enterprise organization uses an IP allowlist, a beta feature that limits access to listed IP ranges. It covers Claude Code when you sign in with your Claude account, which explains the 403 API error. Your personal account and any other organizations remain usable, but this organization stays closed until you connect through a listed network. Home Wi-Fi, mobile data, and a laptop off the VPN won't do.

The block doesn't halt everything that you started. A task that Claude was working on in a chat can continue for up to 24 hours, and you can't open or control that chat meanwhile. Cloud scheduled tasks have no such cutoff: in Claude Code, Cowork, and the unified Claude experience, they keep starting runs on schedule or on GitHub events. You can't open or change them in the Claude apps from where you are.

Your organization can stop new runs in two ways:

- **For you alone:** take away any custom roles that give you the scheduled tasks permission, or remove you from the organization.
- **For every member:** an owner turns off **Scheduled tasks** in claude.ai, under **Organization settings**, on the Capabilities settings page, in the **Remote sessions** section. Scheduled tasks that belong to Claude in Slack can keep running even then.